Teams that want their Claude Platform setup defined in code can cover two groups of resources with one tool. Agents, environments, vaults, and skills are examples from Claude Managed Agents. Workspaces, service accounts, federation rules, and Workload Identity Federation issuers are examples of organization resources. The tool for both groups is the Claude Platform Terraform provider, currently in beta, whose Terraform Registry source address is:

```
anthropics/anthropic
```